A learner heading for the completion badge in "Introduction to Claude Cowork" on Claude Academy meets exactly one quiz along the way. The listed time for it is 8 minutes, and the badge is the item that comes up next after it. That single assessment, placed at the end of the course under "Check your understanding", is titled "Quiz on Claude Cowork".